To save time on a new hire's first day, office IT lead Tomasz copies the settings folder from his own laptop to hers, expecting the API key he typed in to come along.

That shortcut fails in Claude Desktop on third-party (3P). From Claude Desktop 4.4212.0, an API key saved in the in-app configuration window is stored in the `configLibrary/` files, encrypted with the operating system's secure storage where the app can use it (Keychain on macOS, DPAPI on Windows, GNOME Keyring or KWallet on Linux). An encrypted key can be decrypted only through the secure storage of the OS user account that saved it, so a copy of those files alone can't be decrypted elsewhere.

The exception is secure storage that moves with the user. In a Windows roaming profile that carries the user's DPAPI keys, for example, the key also decrypts on the other device.